A client assertion is a JWT that your identity provider issues for your app's **Expected audience**, configured as the app's client authentication. In Claude Platform Linked billing (beta), it travels with the app's `client_id` in every token refresh request, and together the two authenticate the app. Anthropic's refresh samples look for the assertion in one of two places: the file whose path is in the `CLIENT_ASSERTION_FILE` environment variable, or the `CLIENT_ASSERTION` shell variable. In Python, the file is read like this:

```python
import os
from pathlib import Path

assertion = Path(os.environ["CLIENT_ASSERTION_FILE"]).read_text().strip()
```